Why does a houseplant-diagnosis app's report suddenly contain whole agent objects, with no error anywhere? Its developer had asked the `ant` CLI, the Claude API's command-line tool, for a field called `title`, and no listed item has one.

```bash
ant beta:agents list --transform title --format jsonl
```

`--transform` takes a GJSON path, and for a list or a stream it is applied to each item in turn. When the path matches nothing in an item, that item prints in full and the command does not fail. An exit code therefore won't reveal the wrong path; oversized output is the sign. Changing the path to `name` fixes the report.

Adding `--format raw` to a list command changes the outcome. The path then runs against the response body, and a miss exits with code 1, as it does for a command that returns one resource. Agents are a beta resource.